Plugin creates (`POST /v1/organizations/plugins`), version creates (`POST /v1/organizations/plugins/{plugin_id}/versions`), and served-version changes (`POST /v1/organizations/plugins/{plugin_id}`) in the Claude Enterprise Plugins API all fail while the organization's customer-managed encryption key is unavailable. Each returns `400` with `cmek_key_disabled` or `cmek_key_network_blocked`. The served version is the one that members receive, so rolling back and promoting are blocked along with uploads.